**Troubleshooting: 400 errors on Claude API requests that use tools**

Two tool settings can draw a rejection depending on the model or the route to the API.

**Symptom: `tool_choice: type "tool" and "any" are not supported for this model.`**

*Cause.* The request forces a tool call, with `tool_choice` set to `{"type": "any"}` or `{"type": "tool", "name": ...}`, and the model refuses forced tool use. This applies to Claude Opus 5.6 and 5.5, Claude Sonnet 5.6 and 5.5, Claude Fable 5.2 and 5.1, and Claude Mythos 5.2 and 5.1.

*Where it appears.* The 400 is not limited to ordinary message requests. On these models, `count_tokens` and Batches return it too.

*Fix.* Send `{"type": "auto"}` and ask for the tool in the prompt, for example "Use the get_weather tool to answer". `auto` leaves the decision to the model, so confirm that a call was made and retry when none was.

**Symptom: a 400 on `eager_input_streaming` on Amazon Bedrock**

*Background.* Setting `eager_input_streaming: true` on a tool makes its input stream as it is generated, without the API first buffering and validating each parameter.

*Cause.* Some older Bedrock deployments have returned 400 on this field: Opus 4.5 and 4.6, Sonnet 4.0 and 4.5, and Haiku 4.5.

*Fix.* If one of those deployments rejects it, remove the field from the tool definition there.

**Symptom: `eager_input_streaming` is rejected when the client uses a custom `base_url`**

*Cause.* A proxy or gateway standing in front of the API may refuse the field.

*Fix.* Omit it unless you have confirmed that the upstream is the real Claude API.